# Self-test: Claude vision limits, with answers

These questions cover Claude's vision feature, which every model supports. Assume Claude Opus 5.6 on the Messages API unless a question says otherwise.

**1. A pipeline produces TIFF, PNG and WebP files. Which need conversion?**
The TIFF files do. The supported types are JPEG, PNG, GIF and WebP.

**2. How many images fit in one call?**
The ceiling is 600 per API request, falling to 100 for any model whose context window is 200k tokens. A single turn on claude.ai takes 20.

**3. A request with 20 large photos works, and one with 21 returns `invalid_request_error`. What changed?**
Going above 20 images brings in a lower dimension limit for every image in the request. Keeping both sides of each image at or under 3,000 px stays within it on all platforms.

**4. An editor asks Claude whether a news photo is synthetic, and Claude answers confidently. Is the question settled?**
It is not. Claude cannot establish whether an image is AI-generated and may be wrong, so its reply is no basis for identifying fakes.

**5. Is an MRI a suitable input for diagnosis?**
No. General medical images are something Claude can analyze, but it was not designed for complex diagnostic scans such as MRIs and CTs. Its output cannot stand in for a professional's advice or diagnosis.

**6. Claude describes a chart incorrectly. In what order should a developer respond?**
The image comes first: it should be clear, of high quality and correctly oriented. Prompt engineering techniques come second. A problem that survives both steps can be flagged in claude.ai with the thumbs up/down control or reported to the support team.